When Claude Code starts, Claude can receive organization policy, your personal preferences, your team's shared rules and your private notes for the current repository all at once. That happens because CLAUDE.md is more than a single file sitting in the project. It has four possible locations, named managed policy, user, project and local, and each one covers one of those needs. Having a file in one location does not displace the others: at launch everything is loaded together and the contents stack.